A client that streams from the Claude API over raw HTTP, with no SDK involved, reads pairs of lines such as these:

```
event: content_block_stop
data: {"type":"content_block_stop","index":0}

event: message_stop
data: {"type":"message_stop"}
```

The first line of a pair names the event. The second carries JSON, and the same name shows up again under `type`. This wire format is Server-Sent Events, abbreviated SSE.